**Decision Guide: Getting Answers Out of Blackthorn Forge MCP**

Blackthorn Forge MCP is the MCP server that gives Claude tools for working with Blackthorn Events data in Salesforce. A user with a question about an event can work through three checks.

**Does a reporting tool cover it?** The reporting tools handle registration funnels, attendee status, session popularity, email performance and donation reports, along with dashboards, event metrics, ROI and pipeline/finance snapshots. One of Blackthorn's typical requests fits here: "What's registration looking like for the Q3 conference, give me the funnel and where people drop off." Another of its examples is a finance question, "Which sponsors haven't been invoiced yet."

**Is a file needed?** CSV export also belongs to the reporting group. Blackthorn's sample wording is "Export the VIP segment as a CSV."

**Does nothing fit?** Blackthorn supplies an "escape hatch" for anything else. It consists of an object-describe tool and a query tool for SOQL, the query language of Salesforce. The query tool accepts SELECT statements only and enforces a LIMIT, so it retrieves records without changing them.

Requests that change data fall to other tool groups. Blackthorn's examples include cloning last year's user conference into a new event, adding a dietary-restrictions question to a registration form, and scheduling a reminder email for everyone who hasn't checked in yet.

The Claude marketplace listing names four tools individually:

```
salesforce_sobject_create
salesforce_sobject_get
salesforce_sobject_update
salesforce_soql_query
```